**`credentials.create` versus `credentials.update`: the vault ID (Claude Managed Agents, Ruby)**

`client.beta.vaults.credentials.create` and `client.beta.vaults.credentials.update` both need the ID of a vault, the credential store in Claude Managed Agents, but the Ruby SDK has them accept it differently. `create` takes `vault.id` as its leading positional argument. `update` gives that leading position to `credential.id` and takes the vault through the keyword `vault_id:`. Below, `auth` and `new_auth` stand for `mcp_oauth` hashes defined beforehand.

```ruby
credential = client.beta.vaults.credentials.create(
  vault.id, display_name: "Alice's Slack", auth: auth
)

client.beta.vaults.credentials.update(
  credential.id, vault_id: vault.id, auth: new_auth
)
```